**Handover memo: the service that still runs on Claude Opus 5**

You are taking over a support-ticket service whose model is Claude Opus 5. These notes cover what you need in your first week.

*Where the model stands.* Claude Opus 5 came out on July 24, 2026, and its status is Active (legacy). Requests to it still work, but Claude Opus 5.6 has replaced it as the current Opus model, and Anthropic suggests considering a migration. Retirement will come no sooner than July 24, 2027. Read that date as a floor: it is the earliest day on which the model could be retired, and it is a sensible limit for finishing our migration work.

*What to call it.* The identifier depends on the platform that serves the request.

| Platform | Model ID |
| :-- | :-- |
| Claude API | `claude-opus-5` |
| Claude Platform on AWS | `claude-opus-5` |
| Microsoft Foundry | `claude-opus-5` |
| Claude Models on Google Cloud (Google managed or Anthropic managed) | `claude-opus-5` |
| Amazon Bedrock | `anthropic.claude-opus-5` |
| Amazon Bedrock (bedrock-runtime) | `global.anthropic.claude-opus-5` |

Only the two Bedrock rows carry a prefix. Claude Platform on AWS uses the plain ID, even though it also runs on AWS.

*How it thinks.* Claude Opus 5 has adaptive thinking, which means that the model chooses how much to think. We steer that choice with the effort parameter. Our Claude API requests leave effort unset, so they run at this model's default of `high`. Some older modules mention `budget_tokens`. That setting belongs to extended thinking, the manual mode on earlier models.